Priority Tier capacity on the Claude API is committed in TPM (tokens per minute), and US-only inference uses it up faster. Every token consumed with `inference_geo: "us"`, the setting that keeps inference on US-based infrastructure for Claude 4.6 and later models, counts as 1.1 tokens against the commitment. This matches how other pricing multipliers, prompt caching among them, change the burndown rate, which is how quickly tokens draw down committed capacity.